The Competitive Intelligence Agent and the Battlecard Agent are the two AI agents monday.com mapped for marketing competitive intelligence, according to an August 2026 claude.com article. The first monitors competitors, detects and categorizes signals, and sends alerts and weekly briefings. The Battlecard Agent updates battlecards on approved signals and notifies sales immediately.